An admin preparing the staff-use organization for Claude should know that one option there is permanent once enabled and leaves the organization unable to get Enterprise Frontier Safeguards (EFS). That option is HIPAA readiness. Because there is no way to switch it back off, a company that offers the EFS beta to customers and wants EFS internally keeps HIPAA readiness disabled in its internal organization.